The Claude API errors for `limited` cloud sandboxes in Claude Managed Agents (beta) leave a set of calls alone when the key comes from the session's organization. Unaffected calls include:

- reading or archiving agents, sessions, environments or deployments
- deleting sessions or environments
- reading or deleting session resources
- reading, archiving or deleting vaults or vault credentials

The exemption depends on the session's organization owning the key.